Sarang Oh, Analytics/AI Team Leader at Hanwha Solutions, was quoted in Anthropic's June 22, 2026 announcement about Claude Desktop on AWS, Google Cloud, and Microsoft Foundry: "We rolled out Claude Desktop fast through our existing cloud environment — no separate vendor contract. Our own LLM Gateway let one team deploy it to hundreds of users worldwide, with no heavy infrastructure build-out."